Every scanned receipt in an expense app has to end in a call to the function that saves it. The developer has been asking for this in the prompt, now wants to make it mandatory, and wonders whether the token overhead changes.

On the Claude API, `tool_choice` is the setting that requires a tool call without relying on prompting. It also affects the special system prompt that the API automatically includes with `tools`. That prompt has one token count when `tool_choice` is `auto` or `none`, and another when it is `any` or `tool`.

For every model with both counts listed, the `any`/`tool` count is higher. Claude Haiku 4.5 goes from 496 to 588 tokens, and Claude Opus 4.8 from 290 to 410. Claude Opus 5.6, Claude Opus 5.5, Claude Sonnet 5.6, and Claude Sonnet 5.5 have only an `auto`/`none` count listed.